An essay on why software is slow does little for a developer whose users are waiting on a Claude API task to finish. More useful is a real, trustworthy cut in the time each completed task takes, or a direct reply when the developer came with a question. Those two outcomes are the purpose of the claude-api skill's latency optimization guide, which a developer reaches by entering `/claude-api latency-optimize`.